**Q: In Claude's advisor strategy, the big model is in charge and hands chores to the small one, correct?**

That describes the orchestrator strategy; the advisor strategy runs the other way. A smaller model, called the executor, runs the loop. It escalates on demand to a frontier model, which is consulted for plans and corrections.

This shape fits serial work that is hard only in spots. A coding agent is the typical case: it takes many turns between a few real decisions, and those decisions are where advice can matter.

Because the executor triggers each consultation, your frontier-model cost scales with how often the executor gets stuck. It also means an advisor can help only when the executor actually consults it.